**Q: How does the S&P Global tear-sheet skill pick peers, and can I supply my own list?**

You can. Comparable companies, or comps, are an optional input to the tear-sheet skill in the S&P Global plugin (anthropics/financial-services), and they matter for three of its four audiences: Equity Research, IB/M&A and Corp Dev.

When you name specific comps, Claude is told to query financials and multiples for each one explicitly. With no list from you, it has two routes within S&P Global data. It uses whatever peer data the S&P Global tools return, or it identifies peers from the company's sector using the competitors tool.